**Decision guide: what to ask Claude next about your competitors**

Claude supports several kinds of competitive sales work. Choose by the need in front of you.

**You have deal notes but no shared playbook.** Ask for a battlecard library. Claude goes through hundreds of CRM deal notes, surfaces recurring themes in minutes and delivers one dashboard for multiple competitors. Each gets a battlecard, a sales reference with talk tracks, objection handling scripts and positioning strategies.

**Your knowledge is scattered across tools.** Connect the CRM (sales data), Google Drive (competitive research documents) and Slack (team discussions). Claude finds patterns spanning the three, so the cards gain context. When a Slack channel mentions a rival's implementation delays and CRM notes confirm them, Claude gives that weakness emphasis.

**New sales team members need practice.** Continue the conversation and request role-play scenarios based on objections from real losses:

```
Create three realistic sales call scenarios using actual objections from our BackupPro losses. Include the objection, our response, and likely follow-up questions.
```

**You suspect a card is out of date.** Claude can track quarter-over-quarter changes in how a competitor positions itself, which helps you anticipate its moves and adjust strategy:

```
Compare our current DataGuard intelligence to the battlecard from Q2. What has changed in their positioning, and should we update our counter-messaging?
```

BackupPro and DataGuard are example names, so substitute your own competitors and the quarter you want as a baseline.